Which demand letters are serious enough to track as a matter? A deputy general counsel at a software company sends many, and he wants a consistent starting point instead of a fresh debate each time.

In Anthropic's claude-for-legal repository, the litigation-legal plugin's `/demand-draft` skill supplies one through its materiality heuristic. The default is yes, create a tracked matter, if any one of these conditions holds:

- The demand type is `cease-desist`, `breach-cure`, `employment-separation` or `preservation`.
- The dollar value of the desired outcome is at or above the medium-severity band set in `~/.claude/plugins/config/claude-for-legal/litigation-legal/CLAUDE.md`.
- The counterparty is a customer, competitor or frequent adversary according to the dispute landscape, which the plugin captures at cold-start.

When none applies, the default is no. A small demand against a competitor therefore defaults to yes on the counterparty condition alone, though his own call is what gets recorded.